**Q: I removed `ANTHROPIC_API_KEY` from one terminal on my laptop. Is that enough for the Claude SDK to stop using my key, and how can I tell?**

Only if that terminal is the sole place your code runs. To stop using a Claude API key, unset `ANTHROPIC_API_KEY` everywhere the code runs. Wherever the variable remains set, the SDK and the `ant` CLI keep using it and skip looking for a CLI sign-in or Workload Identity Federation.

Afterward, check which credential the CLI now uses:

```bash
ant auth status
```

Review your source as well, because a credential that code passes to the SDK comes before the environment variable.